The claude-code devcontainer feature from Anthropic, which installs the Claude Code CLI globally, can be used directly without the Node.js feature if the container already has Node.js installed. Examples of such containers are one based on a Node.js image and one using nvm. In that case the `features` block of devcontainer.json needs only this entry:

```json
"features": {
    "ghcr.io/anthropics/devcontainer-features/claude-code:1": {}
}
```